**Could Anthropic ever ask us to back up the ZDR marks we set on user profiles?**

It could. Setting the zero data retention (ZDR) mark on an end customer's Claude user profile is a statement to Anthropic that your company established that customer's eligibility in the way your terms require. If your terms require records, the mark also tells Anthropic that you hold those records, and Anthropic might audit them.

Finish the eligibility check before you send the update, which is the beta call that sets `efs_edc_20261119` in `policy_attestations`. When you match against Anthropic's eligibility list, record the list version's ID, the date, and the result for each end customer.